Reviewing a pull request for an open-source chess-club scheduling template, the maintainer stops at one README line. A contributor has written that the place where members' calendar logins are stored "has its own data-handling status, separate from the agent".

The line is wrong. The template uses vaults, the part of Claude Managed Agents (beta) that holds an end user's credentials for third-party services so that sessions can reference them by ID. Vaults share the status of Managed Agents as a whole:

- **HIPAA:** not eligible. This applies to all Managed Agents sub-features, vaults included.
- **Zero data retention (ZDR):** not eligible, with a single exception for self-hosted Managed Agents under Legacy ZDR.

The maintainer asks the contributor to replace the sentence with those two statements and to keep the self-hosted exception attached to ZDR only, since the HIPAA status has no such exception.